The manager of a community garden wants members to see how the year's money moved: dues and a grant came in, and seeds, water and tool repairs took it out. A table of totals hides the proportions, and she would like a picture in which a large expense looks large.

Sankey Diagram Maker, a plugin made by Pagespool and listed in the Claude marketplace on claude.com, fits this need. It shows where something comes from and where it goes as a Sankey diagram, a chart of flows whose bands are as wide as their amounts. If the grant is twice the dues, its band is twice as wide, so members can compare sources and expenses by eye. She can find the plugin at https://claude.com/marketplace/plugins/sankey-diagram-maker, where the listing has an "Add to Claude" link.